What must stay fixed when a live Claude conversation resumes after a release? Freezing the prompt and the tool list is only part of the answer, since the first thing the user's side sent also has to be replayed as last sent. For preserved thinking, the full list is `system`, `tools` and the opening message. Relocating a file out of the opening message or `system` is the exception and costs the earlier thinking. Safety changes and required deletions of secrets, injected text or personal data still apply to live conversations.